Two weeks after moving his product-planning workspace to the version where Claude coordinates threads, Omar decided he wanted the old setup back for quick chats. He worried that going back would wipe out the newer workspace.

Omar had upgraded a classic project, the earlier kind in claude.ai chat and Cowork, to Projects (public beta), and the upgrade archived the original. He can open the original's page and click **Restore**. The new project stays in place, so he ends up with both. What Omar added to the new project during those two weeks isn't copied back to the original.